Half price on all tokens in a Claude API request, with cache reads and cache writes included, is available to work that can wait for asynchronous results. A developer who already uses prompt caching does not have to choose between the two savings, because they combine. The feature that provides this 50% reduction is batch processing, which Managed Agents sessions cannot use.